**"One NCR, one row"**

"One NCR, one row" is the rule that the `ncr-writeup` skill in Claude for Manufacturing applies to the Quality Register, the site's list of nonconformance reports (NCRs). The skill tells Claude to read the existing row first, if there is one, and to carry forward every field that the skill does not own. A second run on the same NCR therefore overwrites its row while keeping the 8D fields written by the `root-cause-capa` skill. After that, Claude is to `set` the row, `list` the collection, compute the register in code and publish it.